Nadia built a help bot that looks up passages in her company's manuals before answering. She tests it by reading a few replies and deciding that they "seem fine," which tells her little when she changes something.

The Claude Cookbook guide "Retrieval augmented generation" (published July 2, 2024) shows a measurable alternative, the end-to-end evaluation. It runs over 100 questions. For each one, a Claude judge compares the Generated Answer with a reference Correct Answer and returns a verdict in this shape:

```xml
<content>
<explanation>The Generated Answer is correct...</explanation>
<is_correct>true</is_correct>
</content>
```

The `<is_correct>` value is true or false. In the recorded run, Claude 3 Haiku generated the answers and Claude 3.5 Sonnet judged them, so current models will give different absolute numbers. A full run takes a while and may hit rate limits depending on usage tier. Nadia can skip it when she needs to conserve tokens.